Positions, orders and executions held in Clear Street accounts can be retrieved from within Claude, and the coverage extends to event contracts and to digital asset orders. A user might ask, for example, "Show me yesterday's filled orders in account ABC123." These lookups belong to the "Positions, orders and trades" features of the Clear Street Studio connector for Claude.